**How close must two prompts be for a Claude cache hit?**

*New to this. My two Messages API requests are about 99% the same, with one word changed in the system prompt. Shouldn't prompt caching reuse most of it?*

Matching is exact. A hit needs a 100 percent identical prompt segment, covering all text and all images up to and including the block marked with `cache_control`. That marked block is the cache breakpoint, the point where the cached prefix ends. A single changed word before or inside it means the segment no longer matches.

Compare the cached sections of both calls and confirm they are identical. If you use explicit breakpoints, meaning `cache_control` set on individual content blocks, also verify that the markers sit in the same locations in each request.